The notification email about a Claude account disabled over indicators of minor activity (signs that the user may be under 18) contains a link for age verification. Through that link, the user has the option to verify their age with Yoti or Persona, Anthropic's third-party providers. If the user passes the age verification process, the Claude account is reinstated.